While comparing a converted file with the original export from a cell counter, a quality analyst sees that the density unit changed from "cells/mL" to "(cell/mL)". She wonders whether the conversion introduced an error.

The change is intended. Instruments may write units in different formats, and the allotropy library normalizes them when producing output in the Allotrope Simple Model (ASM), the JSON-based standard for lab instrument data. The ASM schema overview in the instrument-data-to-allotrope skill of Anthropic's bio-research plugin gives three cases: "cells/mL" becomes "(cell/mL)", "%" remains "%", and "nm" remains "nm". In ASM the normalized units appear next to their values, as in the overview's example measurements:

```json
{ "viable-cell-density": {"value": 2.5e6, "unit": "(cell/mL)"} }
{ "viability": {"value": 95.2, "unit": "%"} }
```

Her viability percentages and wavelengths in nanometers keep the unit strings they had.